**Five intake questions for the owner of a Claude-powered app**

Before the `/claude-api hillclimb` flow starts its loop of running a fixed eval, reading failures and changing the app, these questions expose most of what needs sorting out. Each one comes with the action that its answer calls for.

**1. What outcome are you trying to move, and is that what the eval scores?** An eval may grade a behavior that someone assumes goes along with the goal, such as whether a support reply cites a help article when the aim is resolved tickets. The eval should measure the outcome itself.

**2. Is there already a runner in the codebase?** Look before writing code. An existing runner or wrapper that persists each case's transcript, `model`, `usage` and grade dict is preferable to a new one.

**3. What happens to a case that fails?** Learn whether the runner retries it. If so, learn which attempt provides the grade, which provides the transcript and which provides the usage in the stored results.

**4. Can I see it run?** Execute the eval one time to check that it functions and to see the shape of what it writes. A recent results file is an acceptable substitute when one is handy.

**5. Is this a model migration?** Some owners hill-climb because they are moving to a newer Claude model and want their prompts tuned for it. When that is the reason, every proposed change has to account for the new model's breaking changes and behavioral shifts.